**Exact label for someone else's work under the Claude for Financial Advisors CLA?**

The required marking is "Submitted on behalf of a third-party: [named here]", where the bracketed part stands for the third party's name. Section 7 of the Claude for Financial Advisors Individual Contributor License Agreement v2.2 requires that label on work that is not your original creation when you submit it to Anthropic, PBC, and the marking must be conspicuous. The label is one of several conditions in that clause. Such work goes in separately from your own Contributions, together with complete details of its origin and of any license or other restriction you personally know about.